An inventory script should conclude that a member's plugin is unshared only after checking `next_page`, since a page with no entries is the complete list only when that field is `null`. An unshared member-owned plugin yields an empty list rather than an error. A `404` is what an organization-owned plugin produces, as that kind of plugin has no shares. These are the responses of `GET /v1/organizations/plugins/{plugin_id}/shares` in the Plugins API for Claude Enterprise organizations.